A legal team with no connected repository and no contract list to upload can still begin post-closing contract assignment work, provided the purchase agreement was uploaded at `--init`. Its disclosure schedules include a Material Contracts schedule, and Claude is directed to take the list from there. Only the parties and contract types come through, which leaves the assignment clauses to be reviewed manually. Anthropic's claude-for-legal corporate-legal plugin defines this as Path C of the `--contracts` mode in its integration-management skill.